**Q: I figured `/example-command` in the claude-plugins-official example-plugin was only a frontmatter sample with no instructions for Claude. Is there anything in the body?**

There is. The legacy file `commands/example-command.md` in the example-plugin of anthropics/claude-plugins-official has an Instructions section that tells Claude what to do when the slash command is invoked. It lists three steps:

```
1. Parse the arguments provided by the user
2. Perform the requested action using allowed tools
3. Report results back to the user
```

So Claude is told to parse the arguments the user provided, carry out the request, and report the results. The allowed tools in step 2 are pre-approved in the file's frontmatter as `allowed-tools: [Read, Glob, Grep, Bash]`.